Effort and extended thinking are two settings that users of the Claude apps can choose for themselves. The effort setting determines how much effort Claude puts into each response. The thinking setting determines whether Claude uses extended thinking. A Claude Help Center article on changing the model, effort, and thinking settings describes both in more detail.